**Projects for recurring teardowns in Claude Cowork**

A project in Claude Cowork can be created from a working folder, the folder on your machine that Claude reads from and writes to. For a competitive teardown, the project keeps three things attached: your competitor list, your instructions and memory. Creating one is recommended if you refresh the teardown every quarter.